Lena runs a book club whose members travel together once a year. Her homemade sheet puts each city on its own tab, so nobody can see the options at once.

Claude Academy's travel comparison example for the Claude app shows a layout that she can ask for. Claude places five destinations (Lisbon, Reykjavik, Dubrovnik, Kyoto and Oaxaca) in side-by-side columns, each with a small thumbnail image at the top. The rows cover travel logistics such as flight times and June weather, experience ratings for culture, food, safety and more, and best-for ratings on family-friendliness and couples appeal. Further rows give a budget analysis with an automatically calculated 7-day total, one-line key highlights and clickable official tourism links. The example prompt includes "I want all five destinations visible at once so I can compare them easily," which Lena can reuse with her own cities.